**Can I reuse Claude's generated citations through prompt caching?**

*My study app gets similar cited answers all day. I assumed I could mark the returned citations as cacheable and skip regenerating them.*

That part isn't cacheable. In the Claude API, citations are the pointers to supporting passages that Claude attaches to its response text, and the citation blocks it generates cannot be cached directly. Prompt caching does work with citations on the input side: the source documents those citations point to can be cached. To optimize performance, add `cache_control` to each top-level `document` content block in the request, next to `"citations": {"enabled": True}` in Python. Claude still generates a cited response for each question, while requests that repeat the same document benefit from the cached content.